Dispatchers at a logistics firm send several instructions to an agent in quick succession. Zainab, who built their tool, wants each instruction to show whether it is waiting, running or done, and so far she has inferred this from the order of replies.

Version 0.3.206 of the Claude Agent SDK for TypeScript added `command_lifecycle` frames to stream-json and SDK sessions. They report the state of each uuid-stamped message: `queued`, `started`, `completed`, `cancelled` or `discarded`. Zainab can drive each instruction's status badge from these frames, provided the messages carry a uuid. The same release stopped zero-API results from reporting a stale `duration_api_ms`, which helps if she charts API time. Version 0.3.238 later added the state `refused`, for a cross-session peer message that the session's receive-side policy declines.